# Troubleshooting: the Claude Code cost search kept no changes

**What you see.** You ran `/claude-api hillclimb`, the Claude API skill's search for a cheaper configuration, and it finished without adopting anything.

**This can be a valid outcome.** Anthropic ran two searches on the tau2-bench retail benchmark, both on earlier models. The second started from the lower-cost model at its default effort and kept nothing. The first started from Claude Opus 5 and found Claude Sonnet 5 at `low` effort, 61% cheaper within 2 points. Its savings came from effort and model changes, while prompt edits brought no durable gain. Even that result was inside the preset band by only a fraction of a task and below the search's stricter floor.

**Check the preceding step.** The profiling command should run before the search:

```text
/claude-api cost-optimize
```

It shows where tokens go and applies the levers in order, caching first. The cache breakpoints it produced on tau2-bench retail cut cost per task, and the pass rate fell by less than the spread of identical runs. In separate tests, prompt caching reduced cost by a factor of 4.8 to 7.2 on a research agent and by 83% to 86% on a small triage agent, with faster responses and no quality cost.

**Check the location.** The search runs in the directory that holds your evaluation:

```text
/claude-api hillclimb
```

**Keep both safeguards.** A held-out split, which the search never reads, is where adoption is judged; it rejects changes that fit only the tasks the search saw, as happened with the prompt edits. Baseline repeats, run before the first change, give the adoption gate a noise bar. Anthropic saw identical runs of one configuration differ by several tasks.